TextToQuant is a plugin in the Claude marketplace that backtests plain English trading strategies on real market data. Besides tools such as `get_backtest` and `edit_backtest`, its listing includes these other tools:

```
analyze_conditions
filter_by_context
get_context_trades
get_candles
get_indicator
get_indicator_preview
delete_indicator
create_scan_alert
delete_scan_alert
get_notification_channels
cancel_portfolio_sweep
describe_capabilities
```